**Retiring a federation rule by its ID**

To archive a federation rule through the Claude API, put the rule's ID into the URL and send a POST. The ID fills the string path parameter `federation_rule_id`, which sits between `federation_rules` and `archive`. For a rule whose ID is `fdrl_01SDCCSbTxrXDpWc1phhtcfK`, the request line reads:

```
POST /v1/organizations/federation_rules/fdrl_01SDCCSbTxrXDpWc1phhtcfK/archive
```

In its general form the path is `/v1/organizations/federation_rules/{federation_rule_id}/archive`, and the endpoint is named Archive Federation Rule. It needs an `org:admin` OAuth access token and does not take an Admin API key.